Priyanka builds a policy-tracking agent for a trade association. Some of the pages it retrieves are very long, and she wants a ceiling on how much of each one reaches the model. Many of the documents are PDFs.

The `max_content_tokens` attribute gives her part of what she wants. It is a Number in the `web_fetch` config of `anthropic_beta_bedrock_agent`, the Anthropic Terraform provider's resource for a Managed Agents agent on Amazon Bedrock (the provider is in public beta). It sets the maximum number of tokens of fetched text content included in context per call. The limit does not apply to binary content such as PDFs, so it caps the text pages but not her PDF documents. The value below is her own choice.

```terraform
tools = [{
  agent_toolset_20260401 = {
    configs = [{
      web_fetch = { max_content_tokens = 10000 }
    }]
  }
}]
```